**makebox-crm-ai-agents**

`makebox-crm-ai-agents` is included in AI CRM by MakeBox, a Claude marketplace plugin for working with an authorized CRM (customer relationship management) location through MakeBox MCP. The listing describes its job this way: "Explain the availability of AI agents and knowledge-base operations in the AI CRM by MakeBox Claude directory profile." Its stated function is therefore to explain availability.